**The suggested advisor timing block for coding executors**

Anthropic's timing block for Claude's beta advisor tool (`advisor_20260301`) tells the executor model when to consult the stronger advisor model. The call comes after orientation, such as finding files or fetching a source, and before substantive work: writing, editing or declaring an answer. Further calls belong when stuck, when considering a change of approach, and when the task seems complete. Tasks longer than a few steps get at least one call before committing to an approach and one before declaring done. Short reactive tasks need no repeated calls, since the first adds most of the value.